A newsletter-building agent calls Claude using a key stored in an environment variable, and the same Python program starts the shell where Claude's requested commands run. Before launch, the developer wants those commands to start without inheriting the key.

Anthropic's Python example for the Claude API's bash tool (`bash_20250124`) launches bash through `/usr/bin/env` and unsets three variables on the way:

```python
keys = ["ANTHROPIC_API_KEY", "ANTHROPIC_AUTH_TOKEN", "ANTHROPIC_IDENTITY_TOKEN"]
unset = [arg for key in keys for arg in ("-u", key)]
process = subprocess.Popen(
    ["/usr/bin/env", *unset, "/bin/bash"],
    stdin=subprocess.PIPE,
    stdout=subprocess.PIPE,
    stderr=subprocess.STDOUT,
    start_new_session=True,
    text=True,
)
```

The list comprehension puts a `-u` flag before each name, so `ANTHROPIC_API_KEY`, `ANTHROPIC_AUTH_TOKEN` and `ANTHROPIC_IDENTITY_TOKEN` are absent from the shell's environment. This step covers those three variables only. The real security control for the tool is still to run the whole session inside a container or virtual machine.